**Agent view in Claude Code before the first session**

Agent view, opened with `claude agents` and currently in research preview, has no session list to show until a first session is dispatched. In its place, the screen displays the empty section headers with a description under each, plus a one-line explanation above the input. To dispatch the first session, type a prompt in the input at the bottom and press `Enter`.